**Lots of workloads share our Idira SWA trust domain, and only one should reach the Claude API. Which rule settings tighten that?**

Start with two fields on the Workload Identity Federation rule. Put the workload's full SPIFFE ID, the identity that Idira Secure Workload Access (SWA) assigns it, in `subject_prefix`. Use `*` only if part of the ID changes. Then set `token_lifetime_seconds` to limit how long the Anthropic access tokens last. This excerpt shows both:

```json
{
  "match": {
    "subject_prefix": "spiffe://prod.example.com/k8s-nodegroup/ns/my-namespace/sa/my-service-account",
    "audience": "https://api.anthropic.com"
  },
  "token_lifetime_seconds": 600
}
```

Beyond those, request only the Anthropic audience and keep one rule for each Anthropic service account.